Isolating Claude from sensitive data and actions is the precaution Anthropic suggests against prompt injection during browser automation. The risk is that commands embedded in content, such as text on a webpage or instructions contained in an image, may override a user's instructions or lead to mistakes, since Claude will in some circumstances follow them despite the conflict. No particular Claude model version is named in this warning, which appears in the README of the `browser-use-demo` project in `claude-quickstarts`.